**Q: Does `limit: 20` mean I can only ever see 20 message batches from PHP? How do I reach the rest?**

You can reach them all. Claude API list methods are paginated, and the Anthropic PHP SDK attaches an auto-paginating iterator to each list response:

```php
$client = new Client();

$page = $client->beta->messages->batches->list(limit: 20);

foreach ($page->pagingEachItem() as $item) {
    echo $item->id, PHP_EOL;
}
```

The `pagingEachItem()` loop yields the current page's items and then those of every later page, making additional network requests to fetch them. You never request successive pages by hand. If the current page is all you want, loop over `$page->getItems()` instead, which covers only that page's items.